**Exact JSON shape for declaring my own function on a Claude Managed Agents agent? No SDK.**

Add an object to the `tools` array of `POST /v1/agents` (beta header `anthropic-beta: managed-agents-2026-04-01`). The declaration has five parts: `"type": "custom"`, a `name`, a `description`, an `input_schema` written as JSON Schema, and a `permission_policy` of its own.

```json
{
  "type": "custom",
  "name": "run_linter",
  "description": "Run the project linter on a file",
  "input_schema": {
    "type": "object",
    "properties": {
      "file_path": { "type": "string", "description": "Path to lint" }
    },
    "required": ["file_path"]
  },
  "permission_policy": { "type": "auto" }
}
```

Your code does the execution: once the agent calls the tool and the call is allowed, run it and post a `user.custom_tool_result` event to the session. With the `auto` policy a call can pause for approval. Answer `deny` if nobody is watching the run, and never answer `allow` to every paused call.